The cofounder of a language-learning app keeps a list of every external feature the product depends on and the terms attached to each. A developer has just added the ability to continue long graded-reader stories after Claude pauses, and the cofounder asks what to put in that row.

The entry is Resumable Messages, and its status is beta (header `resumption-2026-10-08`). Two documents cover it together. The first is the company's own agreement with Anthropic, for example the Commercial Terms of Service at https://www.anthropic.com/legal/commercial-terms. The second is the Beta Services section of the Service Specific Terms at https://www.anthropic.com/legal/service-specific-terms.

The row should name both, since the feature is provided under the customer agreement and the Beta Services section alike. If the company's agreement with Anthropic is a different one, that agreement fills the first slot.